What was the Helm chart called in the research preview of MCP tunnels for Claude Enterprise? That earlier version, chart 2, is named `mcp-tunnel`. An organization replacing a tunnel that carries the "This is a beta tunnel" banner gives the new install a different name, `mcp-tunnel-3`, and keeps its files in a separate directory. Removal commands must use the old install's own name, since any that name `mcp-tunnel-3` act on the new install.